The per-server `timeout` field in Claude Code's `.mcp.json` overrides the `MCP_TOOL_TIMEOUT` environment variable, the millisecond limit on MCP tool execution, for the one server that declares it. Very small values behave differently in the two places. In the field, anything below 1000 is ignored. In the environment variable, anything below 1000 is floored to one second.